"Soft-deprecated" is a term that SEP-2596 (created 2026-04-17) retires from the Model Context Protocol (MCP) specification. Existing uses of the label are reclassified as Deprecated, the state of a feature that remains in the specification but is scheduled for removal. The policy recognizes only three feature states, Active, Deprecated and Removed, and soft-deprecated is not among them.